A regional marketing head has campaigns ready in one language and a dozen markets waiting for them. Every launch stalls at the writing and translation step, and he asks how a global trading firm handles the same load.

At IG Group, the marketing team uses Claude for Work for both content creation and translation. Olga Pirog of IG Group says in Anthropic's case study: "We need to produce an immense amount of content in various languages, and Claude's writing and translation capabilities have enabled us to scale globally." The case study reports that this accelerated IG Group's global content production pipeline, and that its marketing teams achieved triple-digit improvements in speed-to-market, meaning how quickly work reaches the market. It credits those gains with significantly improving campaign agility.